# Worked example: importing the same export again in Claude Desktop on 3P

Mara moves to a new laptop that runs Claude Desktop on third-party (3P), version 5.11492.0 or later.

**First attempt.** She imports a folder and gets only her sessions. That result is expected, because a folder import doesn't bring memory or project files.

Had she imported a zip file and seen **Memory and project files weren’t imported**, the fix would be to import the same file again, click **Import** on the **Review** step even if it shows **Nothing new to import**, and click **Import as my own** when asked. If the app doesn't ask, or **Continue** can't be clicked on the step before **Review**, both devices need 4.23118.0 or later and a new export.

**A colleague's case.** Ben imports a zip file onto a nearly full disk, and several chats arrive without their attached files. From 5.11492.0, the app skips an attached file if free disk space would fall below 512 MB during the import. The unzipped export uses the same disk until the import ends, which makes the shortage worse.

Ben frees space, imports the same file again, and clicks **Import as my own**. Each affected session now appears twice: the first copy stays, and a second copy has the attached files.

**What Ben leaves alone.** **Settings > Import & export** shows both imports under **Import history**, and he keeps both. **Remove** next to the first import would delete every session that it brought, including those that were fine. **Remove** next to the newer import would delete the copies that have the files.